A newsroom ran an election-night Slack channel where Claude posted scheduled summaries and published working artifacts. With the coverage over, a platform developer has started listing everything to clean up by hand: conversations, scheduled jobs, remembered context, and published output.

Removing the channel through the Claude Tag API, a beta for Claude Enterprise organizations only, deletes these categories in one operation. It deletes the channel's Claude Tag sessions and their transcripts, including sessions that are still running. It deletes the channel's memory, which is what Claude keeps about the channel between sessions. Its routines, the scheduled tasks, go too, along with the artifacts published from the channel. Some data can remain, such as artifacts that a person now owns. Because running sessions are included and removal can't be undone, the developer confirms that no editor is mid-task and exports any transcripts worth keeping.